**Q: We're behind a proxy that inspects TLS. I only set `ALL_PROXY`, and Claude Code used to sort out the certificates by itself. That seems to have stopped. What should I change?**

Set `HTTPS_PROXY`. Claude Code 2.1.319, released November 6, 2026, changed the automatic certificate repair behind a TLS-inspecting proxy so that it no longer runs when `ALL_PROXY` is the only proxy variable set.

Point `HTTPS_PROXY` at the proxy's http:// URL instead. With a placeholder host and port, that looks like this:

```bash
export HTTPS_PROXY=http://proxy.example.com:8080
```

Despite the variable's name, the value should be the proxy's http:// URL. Replace the example address with your own proxy's address.